A test engineer sees her team's AI system drop a few points on its single overall accuracy number, and nobody can say what broke. Two managers at Carta Healthcare, which builds the Claude-based Lighthouse platform, offer advice in Anthropic's April 8, 2026 article. Matthew Mazzanti, Software Engineering Manager, says: "Build your evaluation framework early, make it granular, and design it to isolate variables. Skip this, and you'll spend more time debugging than building." With such a framework, he says, underperformance can be traced to a specific prompt, a context issue or a retrieval gap, which an aggregate score does not reveal. Hannah Glaser, Applied AI Applications Manager, suggests a first question for teams in this position: are they giving the model what it needs to reason, or asking it to figure things out from whatever is available?